Getting content onto a Felt map through uploads or imports involves four tools, whose names describe uploading contents to a map (`upload_contents_to_map`), preparing a file upload (`prepare_file_upload`), importing a layer from a URL (`import_layer_from_url`) and refreshing a URL layer (`refresh_url_layer`). These tools are part of the Felt Maps plugin listed on the Claude marketplace.